Invited users can sign in with their work email address when no identity provider has been connected, so single sign-on is not required for a Claude Desktop 3P deployment with Anthropic-hosted settings. It is still the recommended choice, and the order matters: configure single sign-on first, then invite people. This guidance belongs to the setup of the Enterprise Admin Console.